Context7 fetches up-to-date code examples and documentation and places them directly in the context of a large language model (LLM), meaning the text the model has in front of it while it works. Its listing in the Claude marketplace claims three results from this: "No tab-switching, no hallucinated APIs that don't exist, no outdated code generation." These benefits are the listing's own description of Context7.